A used-car valuation site wants two controls: "skip the auction-price lookup" and "halt everything". Both currently send the same request, and both stop the entire job.

In Claude Managed Agents (beta), each agent works in its own session thread, and the `user.interrupt` event stops threads. Sent without `session_thread_id`, it interrupts every non-archived thread, including the primary one. That suits the second control. The first must name its target, as in this Python call:

```python
client.beta.sessions.events.send(
    session.id,
    events=[{"type": "user.interrupt", "session_thread_id": thread.id}],
)
```

Sessions with dynamic workflows have exceptions. An interrupt ends no workflow run, and one that names a run's thread stops nothing. It closes the pending tool calls of other child threads, but the site should not rely on it to close those of a run's thread.